# Help desk questions: Claude Code on managed Windows PCs

**A user types `claude` and gets a desktop app window. Is the CLI broken?**

Check first for an old Claude Desktop installation. An older version of Claude Desktop may register its own `Claude.exe` in the `WindowsApps` directory. That entry takes PATH priority over the Claude Code CLI, so the command starts the Desktop app. Bringing Claude Desktop up to the latest version resolves it.

**A user set `CLAUDE_CODE_GIT_BASH_PATH`, the variable that points Claude Code at a specific Git Bash, and the file exists. Why isn't it used?**

Start with the file name. It must be `bash.exe`, `sh.exe`, `bash` or `sh`. The `git-bash.exe` launcher from Git for Windows doesn't qualify. For an unaccepted name, and equally for a missing path, Claude Code v2.1.219 and later drop the variable and fall back to auto-detecting Git Bash. Running with `--debug` shows the warning that gets logged.

**The name is right and the path is right. What is left?**

Endpoint security software may be getting in the way. Examples include AppLocker, software restriction policies set through Group Policy, and EDR agents.

**What should the IT team change in that case?**

The endpoint protection policy needs an allowlist entry for `claude.exe` and for the processes that it spawns. Those include `cmd.exe` and `bash.exe`.